**Q: Suppose the Illustrative Mathematics lookup returns several possible lessons. I believe the differentiation skill asks the teacher which one is meant before going on. True?**

True. When `find_curriculum_lessons` returns multiple candidates from the Learning Commons Knowledge Graph, Anthropic's `k12-lesson-differentiation` skill has Claude echo each `fullOrdinalName` and `lessonName` back to the teacher to confirm. After confirmation comes this call:

```
find_materials_for_lesson(lessonIdentifier, materialSource=["lesson", "activity"])
```

The skill extracts three things from the result: activity names and their sequence, the problem types and unknown positions addressed, and discourse moves. These ground the design of tier tasks in the actual lesson structure. Student-facing text must not be reproduced verbatim.